Session resources in Claude Managed Agents (beta) can be read or deleted from a `limited` cloud sandbox with a key from the session's organization. Two related Claude API calls are restricted there: adding a file to a session and rotating a repository's token. Each returns 400 with the session's organization's key and 400 or 403 with another organization's key. The errors arrive in stages from December 14, 2026.